Beatriz, an operations manager, uses Cowork in the Claude Desktop app and never opens a terminal. One morning her session stops with:

```text
Authentication required · Sign in again to continue
```

A developer friend tells her to type `/login`, the advice that goes with Claude Code's `Not logged in · Please run /login` error. The underlying condition is the same: no valid credential is available for the session. The wording and the remedy differ in a session that the Claude Desktop app runs, such as the Code tab or Cowork. There the message reads `Authentication required · Sign in again to continue`, and Beatriz recovers by signing in again from the Desktop app itself.